Token counting for Claude Mythos 5.2 and Claude Fable 5.2 on Amazon Bedrock has the status "unconfirmed", meaning it was not verified in either direction. That differs from its status for Claude on Bedrock in general, which is GA. Bedrock serves these two models only on `bedrock-runtime`, so the platform-wide GA status does not settle their case. The feature is not known to work with them there, and it is not known to fail.